`ToolError` can be raised with a list of content blocks from a `@beta_tool` function in the Anthropic Python SDK, which lets the tool show the model a picture of the failure. The list below pairs a `text` block describing the problem with an `image` block holding a base64 PNG:

```py
raise ToolError([
    {"type": "text", "text": f"Failed to load page: {result.error}"},
    {"type": "image", "source": {"type": "base64", "data": result.screenshot, "media_type": "image/png"}},
])
```

The `result` object comes from the tool's own page capture. Images in the error are not delivered from a browser or computer toolset, which send only the text blocks.